Fatima maintains an open-source library. This week she has to rule on suggested edits to the user guide, comment on a contributor's pull request, and show a newcomer how the modules connect. She would like a visual tool for each job.

The playground skill in Anthropic's claude-plugins-official repository builds playgrounds, meaning single HTML files with controls, a live preview and a prompt to copy back into Claude. Three of its templates match her tasks. For the guide, `templates/document-critique.md` covers document review, presenting suggestions with an approve/reject/comment workflow. For the pull request, `templates/diff-review.md` covers code review of git diffs, commits and PRs with line-by-line commenting. For the newcomer, `templates/code-map.md` covers codebase architecture, including component relationships, data flow and layer diagrams. The skill directs Claude to load whichever template matches the request.